**Memo to the finance team: Claude Platform terms about usage and payment**

Engineering proposals mention several Claude Platform features that touch usage, capacity or billing. This memo defines them.

*Token counting* measures how many tokens a message contains before it is sent to Claude. It reports a size and sets no limit.

*Session budgets* do set a limit. A session budget is a hard cap on spending for one session, in US dollars, measured at public list prices. When reviewing a Claude Managed Agents budget, read the amount in cents: "500" means $5.

*Task budgets* are measured in tokens. A task budget informs Claude of the tokens available for a full agentic loop, the run of steps an agent takes on a task, so that it can plan its work and wrap up before they are gone. A proposal that needs a dollar ceiling should name a session budget.

*Prompt caching* reuses a prompt prefix from a recent request, which lowers processing time and cost. Engineers can turn it on in two ways. Automatic caching takes one top-level `cache_control` field. Explicit cache breakpoints put `cache_control` on individual content blocks, giving exact control over what is cached. The price of a cache read differs by model, so a forecast needs the figure for the model in use.

*Service tiers* let a request draw on our organization's Priority Tier capacity.

*Linked billing*, a Messages API feature, changes who pays. Customers of our product can cover the Claude usage in it through a Claude organization of their own.